A developer is building a warehouse restocking agent whose steps vary widely: some are simple lookups, others weigh several suppliers. The company buys Claude through Microsoft Foundry and Claude Models on Google Cloud (Google managed), and the developer is choosing which API to build on.

Adaptive thinking suits such agent work, because Claude decides afresh on every request whether to reason. On Claude Models on Google Cloud (Google managed), Microsoft Foundry (hosted on Anthropic) and Microsoft Foundry (hosted on Azure), the Messages API is the only API listed for it. These three have no Managed Agents entry.

On those platforms, the developer runs a tool loop over the Messages API with a supported model, such as Claude Sonnet 5.5, and `thinking` set to `{"type": "adaptive"}`. Adaptive thinking in Managed Agents, where it is always on, is listed for the Claude API, Claude Platform on AWS and Claude Models on Google Cloud (Anthropic managed).